A two-person team building a language-tutoring app has decided to read safety results in the console and wants the alert emails from self-hosted Claude Managed Agents to end entirely. One of them plans to delete both addresses and leave the list blank.

That edit would keep the server from starting, because it rejects an empty `mail.recipients` list. To end all risk detection email, remove the entire `mail` section from the server's settings file and apply the change. Taking an address out of `mail.recipients` is the right move only when one person wants to stop while others remain; an administrator does that and applies the change.

The team should know what it is giving up. Risk detection emails on two occasions: when a daily check turns up new high-risk sessions, and when it pauses an agent.